**Interval formats and rounding in Claude Code's /loop**

*I asked `/loop` for `7m` and got a different cadence. Bug? And can I go down to seconds?*

It's expected behavior. Claude converts a `/loop` interval to a cron expression, and values that don't map to a clean cron step, such as `7m` or `90m`, are rounded to the nearest interval that does. Claude tells you what it picked.

The unit `s` for seconds is accepted, alongside `m` for minutes, `h` for hours, and `d` for days. Seconds are rounded up to the nearest minute, because cron has one-minute granularity.

The interval can lead the prompt as a bare token or trail it as a clause:

```text
/loop 30m check the deploy
/loop check the deploy every 2 hours
```